Time from scan to shipped fix, meaning how long it takes to go from scanning code to having the repair released, is the metric that matters for security teams today, in Anthropic's view. The company makes this claim on its webinar page titled "Claude Security: Putting Claude to Work for Defenders". Closing that gap is, by the same page's account, what Anthropic built its code-scanning and patch-generating product, Claude Security, around.